**Required arguments of an MCP prompt in Claude Code**

A required argument is an input that an MCP prompt, a saved message on an MCP server, needs from the person running it. Claude Code won't run the prompt without it. Take a prompt named `book_team_meeting` whose required argument `day` holds the meeting date. A developer who leaves out the date gets a reply from Claude Code that the argument `day` is missing, and the prompt does not run.